When needed information is missing, a model can either ask the user for it or fill the gap with a reasonable inferred value. A reference answer used for grading in Anthropic's Claude Cookbook guide on retrieval augmented generation, published July 2, 2024, assigned these two tendencies to two older Claude 3-era models. Inferring sensible values without asking was the habit it attributed to Sonnet. Going back to the user with a question was the behavior it said was more likely from Opus.